A spreadsheet add-on vendor sells some seats itself and others through resellers. One company that bought through a reseller, and has no agreement with the vendor, turns up on Anthropic's list of qualifying firms. The developer wonders whether to flip it to no-retention mode.

The answer on Claude Platform is no. For zero data retention (ZDR) on the models that the eligibility check covers, an end customer (the vendor's customer) needs a direct agreement with the vendor plus one of two things: a place on Anthropic's eligibility list, or a pass on criteria that Anthropic approved in writing. A list match without the direct agreement falls short. The vendor must not start serving anyone outside those two groups with ZDR, and ineligible end customers get standard data retention on those models.